Mei's platform team keeps its Claude Code plugin catalog on the company's own git server, and the administrator has already approved that server. Still, when Mei runs `/plugin marketplace add` with the short `owner/repo` form, she gets `Marketplace source '<source>' is blocked by enterprise policy`, followed by a `Tip:` that the shorthand assumes github.com.

The tip explains the failure. The managed allowlist, `strictKnownMarketplaces`, permits a git host by hostname, while the `owner/repo` shorthand points at github.com. Claude Code therefore checked a github.com address against the policy, not the internal host.

Because the repository lives on the internal host, Mei adds the marketplace again with its full URL:

```text
/plugin marketplace add git@git.example.com:owner/repo.git
```

She replaces the hostname and path with those of her team's repository.